**How much about my company does the Verification Portal show, and can the customer decline?**

*Before we send enrollment links out, I'd like to know what appears on screen once they've logged in.*

Your end customer sees your Anthropic organization's name and the user profile's ID. The portal presents a card titled **Link your partner profile** that lists four things: your platform, the profile ID, the customer's own organization, and when the invitation expires.

They have two choices on that card. **Link profile** accepts and links the user profile to their organization. **Skip for now** takes them on to the portal with nothing linked, so opening your link doesn't commit them to anything.